For cost purposes, a question put to Claude in Claude Academy is treated like a chat message and draws on the asker's normal Claude usage. What follows depends on the plan. An organization on usage-based Enterprise is billed for it as usage. A Team or seat-based Enterprise organization with usage credits turned on remains under its current monthly spend limits. No extra fee comes with turning on Claude in Academy, and no seats are added or consumed by it.